The designers at Elena's studio find `deploy-tools` cryptic in their list of Claude Code plugins. Elena tried putting a friendly title with a space and capitals into the plugin's identifier, but the identifier doesn't allow spaces.

The `displayName` field in `.claude-plugin/plugin.json` is made for this. Claude Code shows it in the UI in place of `name`, and it may contain spaces and any casing.

```json
{
  "name": "deploy-tools",
  "displayName": "Deploy Tools"
}
```

Namespacing and lookup never use `displayName`, so an agent called `reviewer` still appears as `deploy-tools:reviewer`.

If the designers install the plugin from a marketplace and see a different title, Elena should check the marketplace entry. For a marketplace-installed plugin, a `displayName` on that entry takes precedence over the value in the manifest.